A developer who wants to give Claude extra capabilities can package instructions, scripts, and supporting resources into an organized folder. That folder is what the Claude Platform calls an Agent Skill. Writing one is not always necessary, because the Claude API also offers Skills that Anthropic has already built. Those pre-built Skills sit alongside the custom Skills that developers upload themselves.